Whenever an organization's AI security server denies a request through Inference hooks (a Claude Enterprise-only feature), the denial leaves a trace in the Activity Feed. Every denial is logged as a compliance activity, and the entry includes the `reference_id` supplied by the server. To find these entries, look for the activity type named `inference_hooks_request_denied`.